An engineering manager trimmed a list of permitted websites in Claude Desktop on third-party (3P) down to three hosts and assumed that the laptops could now contact nothing else. Then a developer's Code session fetched a page from a fourth site.

The list he edited is the agent egress allowlist, set by the `allowedEgressHosts` key, and it doesn't limit all traffic from a device. These are the main cases:

- **Pass through the allowlist, then the perimeter firewall**: Web Fetch in the Claude tab and sandboxed shell commands.
- **Not blocked by the allowlist**: inference, hooks that run a command, unsandboxed shell commands, and Web Fetch in Code sessions. This traffic goes to the perimeter firewall.

The second group lists examples and isn't exhaustive. To restrict what the device can reach, he needs rules on the corporate perimeter firewall, which lets traffic through to the hosts that the company allows.